A middle school history teacher has one lesson on a town's past and three groups of students who read at very different levels. She wonders what kind of material each group should start from. The social studies reference file of Anthropic's `k12-lesson-differentiation` skill, in the GitHub repository anthropics/k12-teacher-skills, sets an entry point for each tier. The Below tier starts Concrete/Visual: a photograph, map, artifact or heavily annotated short excerpt, with 1 source and a scaffolded analysis frame. The At tier is Representational/Textual: a leveled text or lightly annotated primary source, 1–2 sources, and structured questions. The Above tier is Abstract/Argumentative: full primary source(s) or complex secondary text, 2–3 sources, and an open synthesis or argument task. All three tiers still work on the same essential question and source context, with different supports.